For solo practitioners, the `cold-start-interview` skill of Anthropic's litigation-legal plugin (claude-for-legal repository) singles out two parts of the practice profile, the configuration file written at setup, as the ones adjusted most. One is the fee structure, meaning the contingency percentage or hourly rate. The other is the side default, which is plaintiff or defense. The skill attaches a warning: "a wrong default there skews every demand-letter and chronology output."